A stockroom clerk scanning a list of parts nearly pulls the wrong item because two codes differ only in the last character, a letter B on one and a digit 8 on the other.

The Claude for Manufacturing plugin's artifact style guide, which sets the look of the HTML pages its skills produce, addresses this kind of mix-up through type. It says part numbers and work order numbers are identifiers, not prose, and that they belong in the mono (monospace) font, IBM Plex Mono. The reason it gives is that similar-looking strings should be distinguishable at a glance, and its example pair is `PN-4471-B` and `PN-4471-8`. On a page that follows the guide, the clerk sees both codes set in mono rather than in the body font used for prose.